**Removing a rollup rule: API or support**

Whether a user can remove a TRES Finance rollup rule through the API depends on its status. An active rule cannot be deleted that way, so the user has to contact TRES support. API deletion works solely for rules that are still PENDING. The tres-rollup-rules skill in the TRES Finance plugin for Claude Code, which handles these sub-transaction aggregation rules, lists active rule deletion among the actions unavailable through the MCP connector.